**Five mistaken beliefs about project tags in Claude Enterprise**

Project tags label claude.ai projects with a tag key and a value, such as `cost_code` and `CC-2075`, so that usage and cost can be grouped by that value. The Admin API for them is in beta for eligible Claude Enterprise organizations (beta header `ce-project-tags-2026-10-09`).

*"The project tag endpoints will give me every project to loop over."* They don't list projects. You bring the ID, and where you get it differs between classic projects and projects in the new projects experience.

*"The ID is always in the browser's address bar."* Not for a classic project, the kind that bundles chats. Its `claude_proj_` ID differs from the one in its claude.ai URL and comes from a CSV export in claude.ai, the Analytics API, or the Compliance API.

*"Once every project is tagged, all spend has a project tag."* Some usage has no project. A project's tags apply only to usage inside that project, and only in some Claude products.

*"Removing a tag can be undone by setting it again."* A tag is removed by sending `null` for its tag key in an update, for example `tags={"team": None}` in the Python SDK's `client.beta.organization.apps.projects.tags.update`, which returns the remaining tags. Whatever usage occurs while the value is missing stays untagged in reports even after the tag returns. When the tag key or the value is archived, the tag can't be set again at all.

*"The spend page adds up project tags and nothing else."* The spend by project or tag page, found under **Organization settings** at `https://claude.ai/admin-settings/usage/projects`, shows totals when you group by a tag key. Those totals include tags on chats and sessions too.